**Typed command versus task context in Anthropic's sample plugin**

Task context is what activates two parts of Anthropic's sample Claude Code plugin: the example skill and the example Model Context Protocol (MCP) server. A third part is started by hand, when the user enters `/example-command [args]` to run the example slash command. These are the usage notes for example-plugin, which lives at `plugins/example-plugin` in the claude-plugins-official GitHub repository.